**Q: I'm new to Claude Code. When it hands part of a job to a subagent, does the main conversation have to sit and wait?**

Not by default, since Claude Code 2.1.198. A subagent is an agent that Claude launches to handle a delegated task, and that release made subagents run in the background by default. Claude keeps working while they run and is notified when they finish. Before 2.1.198, background subagents had been a gradual rollout. The same version also made Claude in Chrome generally available, so both changes share that release number.